Staff at a design agency ask an internal buying assistant about software before requesting a license. When someone types an unusual product name, the assistant, running Claude Fable 5.1 at `low` effort, either skips its search tool or searches only for a similar name that it knows better.

Anthropic's search nudge for Claude Fable 5.1 fits here, and it belongs in the system prompt:

```text
When a query centers on a name you do not confidently recognize, or recognize from a fast-moving area like AI models and developer tools where the landscape shifts within months, the name itself is the thing to verify: search before answering, and include the name as the user wrote it in at least one query alongside any reformulations. This holds even when you have some background on it — partial background is exactly what makes an out-of-date answer sound authoritative, so familiarity is not a reason to skip the search.
```

It covers two kinds of names: those the model doesn't confidently recognize, and those from areas that shift within months. Reworded queries remain allowed, provided at least one query carries the name just as the employee typed it.